**Q: I keep putting together the same kind of class newsletter over and over, and I'm tired of it. Someone told me Claude Cowork can take a job like that and run it on a schedule. True?**

True, according to Anthropic. As part of Claude for Teachers, its free offering for US K-12 educators and districts, Anthropic presents Claude Cowork as a way to cut down on repetitive work. You set a task up once, and Claude then handles it on a schedule in Cowork. Newsletters are one of the three examples Anthropic gives, together with lesson folders and resource lists. Educators can also use Cowork to create new lesson plans or update existing files on their desktop.